An operator who runs `cma-server-admin` to create an environment, a developer who types an `ant` command, and a script that calls the Managed Agents API through the SDK all send requests to the same place in self-hosted Claude Managed Agents: the server that you host, `cma-server`. That server has to authenticate each request, and all three callers hold the same kind of credential for it. That credential is the server API key, one of the three credentials that the self-hosted option uses.